At `high` effort or below, a Messages API caller can have Claude Sonnet 5.5 (`claude-sonnet-5-5`) start working with no up-front thinking, meaning no reasoning ahead of its answer or first tool call. Above that effort level, the option is not available. Code that handles the response should still expect thinking blocks, since this model keeps sending its progress updates in that form. The setting behind this behavior is the `between_tools` thinking type, written in the Python SDK as:

```python
thinking={"type": "between_tools"}
```